Location data on Anthropic's commercial products, such as Claude for Work and the Anthropic API, serves two separate purposes. The first is optional: location can be used to enhance product features like web search, and this use can be disabled. The second is mandatory: Anthropic collects location information for security and anti-abuse reasons, and no setting turns that collection off. Switching off the optional use therefore leaves the mandatory use in place.